A mismatch between what the system prompt says and what the sandbox contains is the risk of switching memory off on the wrong self-hosted Claude Managed Agents worker (beta). The prompt keeps describing the attached memory stores, yet the worker hasn't downloaded them and won't sync them, and the session proceeds without them. So switch it off only where sessions attach no stores. The switch is the `EnvironmentWorker` memory sync interval, set to `None` in Python (`memory_sync_interval`), `null` in TypeScript (`memorySyncIntervalMs`) or `-1` in Go (`MemorySyncInterval`).